The fto-triage skill belongs to the ip-legal plugin (the IP Counsel plugin) in Anthropic's claude-for-legal GitHub repository. It performs freedom-to-operate (FTO) triage, meaning a structured first look at patents that might block a product. It is explicitly not an FTO opinion. The skill instructs Claude never to conclude that a product is clear to launch, and where there is uncertainty, Claude is told to flag the issue and leave the decision to patent counsel.